**Walk me through the checkpoints. A Cowork user asks for tomorrow's calendar and Claude calls our O365 MCP connector. Where does Inference hooks step in?**

At up to three points, and at each one the flow waits for a verdict from your Claude Enterprise organization's AI security server (the HTTPS service that answers allow or deny):

1. **Prompt:** "Find my calendar for tomorrow" goes from Cowork to Claude. Hooked.
2. **Tool call:** Claude asks the O365 connector to check the calendar. Hooked only with **Validate tool calls** on.
3. **Tool result:** the connector returns the meetings to Claude. Hooked.

The fourth step, Claude's final response carrying the schedule back to the application, is not hooked today, so your server gives no verdict on it.